# The trace settings of a telemetry destination

Anthropic's Terraform provider, which is public beta software, includes a data source named `anthropic_beta_telemetry_destinations`. It returns telemetry destinations in a list called `items`. Each destination has an ID of the form `tdst_...` and a registered OTLP/HTTP endpoint to which the API delivers data. The settings for the traces a destination receives are grouped under `items.traces`, which has four read-only attributes: the String `content_mode`, the Boolean `enabled`, the String `endpoint_url` and the Number `max_content_bytes`.

`enabled` reports whether the destination receives traces at all. The other three describe what is sent, how much of it, and where it goes.

What is sent depends on `content_mode`. This attribute describes what the exported spans contain, a span being one of the records that make up a trace, and it takes one of two values: "metadata_only" or "content".

How much is sent is bounded by `max_content_bytes`, the largest number of bytes of content that a single exported span can hold. In this setting, content covers model prompts and responses as well as tool inputs and outputs. Anything longer is shortened by the API to that size before the span is delivered. A value of `null` means that only the API's own maximum applies.

Where traces go is settled by `traces.endpoint_url`. When it holds a value, that value is the full URL the API posts traces to, returned exactly as it was registered. A destination without such a URL shows `null`, and the API then builds the address by appending `/v1/traces` to the destination's top-level `endpoint_url`.